**Q: What kind of value shows up in `manifest_error_code` when Claude validates a marketplace zip? I'd like a realistic one for a test fixture.**

One example is `marketplace_sync_manifest_not_found`. In a sample report from the Claude API endpoint Validate Plugin Marketplace Archive (`POST /v1/organizations/plugin_marketplaces/validate_archive`), it appears with these values:

```json
{
  "manifest_error_code": "marketplace_sync_manifest_not_found",
  "total_plugin_count": 0,
  "valid": false
}
```

`manifest_error_code` is the stable identifier for `manifest_error`, which is set when nothing could be validated: the archive was unreadable, or `marketplace.json` is missing, malformed or over a limit. `total_plugin_count` is 0 when `marketplace.json` couldn't be read. More codes may be added, so handle unknown ones. The endpoint is for Claude Enterprise organizations only, excluding Claude Platform (Claude Console) organizations and those with HIPAA readiness enabled.